**Q: I'm building a claim chart for a negligent misrepresentation count with Anthropic's litigation-legal plugin. What elements does it start me with, and is there anything I should watch for?**

The claim-chart skill's element templates, in the GitHub repository anthropics/claude-for-legal, give five baseline elements drawn from Restatement (Second) of Torts § 552:

1. Misrepresentation of material fact
2. No reasonable grounds for believing it to be true
3. Intent to induce reliance (or made in the course of business for guidance of others)
4. Justifiable reliance
5. Damages proximately caused

Two cautions come with the list. Some jurisdictions require a fiduciary or special relationship, while others do not. Also, the economic loss rule may bar recovery where the loss is purely economic. Your jurisdiction's pattern jury instruction or governing statute controls, so confirm the elements before mapping.